For a conference slide, a developer who builds an agent for converting knitting patterns wants to describe the hosted container her agent works in. She guesses that the container, where each run starts fresh, might be classified differently from the rest of the agent product, and she leaves the HIPAA line blank until she checks.

The container is a cloud sandbox in Claude Managed Agents, defined by a `type: cloud` environment and currently in beta. Its HIPAA status is the same as that of the whole product. Managed Agents is not eligible for HIPAA, and that status applies to all Managed Agents sub-features, so cloud sandboxes are not HIPAA eligible either. The fact that every session gets its own isolated Linux container does not create an exception. The correct entry for her slide is "Not eligible".